**Minimum Go SDK versions for thinking and speed features**

A Go application that relies on the generally available thinking display setting needs `anthropic-sdk-go` 1.27.0 (2026-03-16) or later. Fast mode on the model `claude-opus-4-6` requires an earlier minimum, release 1.22.0 from 2026-02-07. Adaptive thinking goes back further still, to Anthropic Go SDK release 1.21.0 of 2026-02-05, the same release that introduced Claude Opus 4.6.